**Q: I'm new to running our Claude Enterprise account and we're about to restrict it by IP address. What actually gets locked down? Just the chat window, or people's projects and artifacts as well?**

A: More than chat. With IP allowlisting on (an Enterprise-only feature that limits access to approved IP addresses), these are among the things reachable only from allowlisted addresses:

- chats and projects
- artifacts, including Claude Docs and other artifact types
- artifact links shared within your organization

Note the gap: an artifact shared outside your organization is not limited by the allowlist. An internally shared link requires an approved IP address, while an externally shared artifact doesn't.